After an Owner adds usage credits or raises the spend limit at claude.ai/admin-settings/usage, which is the **Organization settings > Usage** page, Claude Code's PR Steward still needs a trigger on the GitHub pull request. A bot's pull request needs a `@claude steward` comment. On other pull requests, a person who had requested PR Steward repeats the request, and where there was no request, the next push starts it. These steps answer the comment `PR Steward hasn't started: your organization has no extra usage available`.